A sales-coaching product adds saved account notes to its agent. Afterward, sessions with notes stall right after a container picks them up, and the worker logs `the work item carried no sessions token`. The developer expected the agent to carry on without notes.

Claude Managed Agents self-hosted sandboxes (beta) fail here by design. The SDK's `EnvironmentWorker` uses the work item's per-session `secret` to download memory stores. While memory support is enabled, a work item that arrives without a `secret` for a session with stores attached fails instead of running memory-less.

One cause is the spawn script. `ant beta:worker poll --on-work` does not set `ANTHROPIC_WORK_SECRET`, so read it from the work-item JSON on stdin:

```bash
ANTHROPIC_WORK_SECRET="$(jq -r '.secret // empty')"
export ANTHROPIC_WORK_SECRET
```

Forward it with `-e ANTHROPIC_WORK_SECRET` on `docker run`. The other cause is that memory on self-hosted is not enabled for the organization.